"Couldn't connect the gateway. Try again." is one of several generic errors in Claude Tag's **Federated agent access** dialogs, where admins connect gateways, AWS roles, Google Cloud identities and authorization servers. The others are "Couldn't add the gateway to the bundle.", "Couldn't connect the role. Try again.", "Couldn't connect the identity. Try again.", "Couldn't register the authorization server. Try again." and "Couldn't connect the authorization server. Try again." Each one means that the request failed for a reason the dialog doesn't name, most often a temporary one. Try once more, and contact your Anthropic account team if the message persists.